**Which fields go in a `wag` credential, and can I edit them later?**

A `wag` credential sets up workload authorization grants in Claude Managed Agents, a by-request Claude API beta that lets an agent call an OAuth-protected MCP server under its own identity. Set `type` to `wag` and provide `mcp_server_url`, the server's `https` URL as declared on the agent. Two more fields, `scope` and `aud_tenant`, are optional, and the MCP server's documentation tells you which of them to set. Here is an `auth` object with one optional field:

```json
{
  "type": "wag",
  "mcp_server_url": "https://mcp.example.com/mcp",
  "scope": "tickets:read"
}
```

As for editing, `mcp_server_url`, `scope` and `aud_tenant` are immutable. To change any of them, replace the credential.